An engineer porting a Go service for smart-thermostat support searches the Claude Console for a way to make an API key and add two colleagues. The organization was created through Claude Platform on AWS, and the habits from the first-party Claude API don't apply.

On this platform, authentication and access belong to AWS. Requests authenticate with AWS credentials or with API keys generated in the AWS Console, where the **Claude Platform on AWS** service page has an **API keys** entry. Those keys are not generated in the Claude Console. Organization membership is likewise managed in AWS IAM, so the colleagues get access there.

The code changes as well, since the Anthropic SDK has a separate client class for Claude Platform on AWS, in beta. In Go the client comes from `anthropicaws.NewClient()`; TypeScript uses `AnthropicAws`, and Ruby uses `Anthropic::AWSClient`.